After a few developers tried AI coding agents on their own, the CTO of a small game studio decided that everyone should use them by default. He has been treating the rollout as a question of tooling, and he wonders whether that is where the real difficulty lies.

The description of Fiona Fung's Code with Claude session on running an AI-native engineering org argues that it lies elsewhere. In its words: "When agentic coding goes from individual tool to org-wide default, the tool isn't the hard part…your processes are." The claim is tied to that specific transition, which is the one his studio is making.

Fung, Leader for Engineering and Product for Claude Code and Cowork, draws on Anthropic's own case, where the bottlenecks changed in review, ownership and hiring, and norms were rewritten to keep shipping. A recording of the session is available to watch on claude.com.